**Briefing for admins: running a Claude pooled budget**

A pooled budget in Claude gives a group a single monthly amount to share. This briefing covers what an admin meets before, during and after setting one up.

*Eligibility.* Two kinds of plan qualify. Usage-based Enterprise plans have pooled budgets. Standard or Premium seat plans have them when usage credits are enabled, with a restriction: on a seat plan, the pool governs usage credits and nothing else.

*Choosing the amount.* An admin does not have to start from a blank figure. During setup, Claude's pooled budget feature proposes an amount, and that suggestion is derived from the group's recent usage.

*Monitoring.* Email alerts mark four points in the consumption of a budget:

- 50%
- 75%
- 95%
- 100%

These emails go to admins who have billing permissions. The last two thresholds sit only five percentage points apart, so the 95% email is the final alert that arrives before the budget is fully spent.

*Requests from members.* Anyone who hits a limit can ask for more from inside Claude. The request is routed to admins.

An admin with billing permissions can therefore hear about budget pressure through two channels. The threshold emails report how much of a budget has been consumed, and member requests show which people have reached a limit and want more.